**Q: I'm making ad clips with QuickDesign and Seedance. Can't I just ask Seedance in the prompt to put captions on the video and skip a step?**

The QuickDesign skill, a Claude Code skill in the anthropics/claude-plugins-community repository, tells Claude never to do that. Its auto-subtitle reference says that captions Seedance derives from a prompt are hallucinated, with partial sentences, paraphrased words and wrong timing. Under the skill's `no-music-no-subtitles.md` rule, every Seedance prompt should include this line:

```
No subtitles, no captions, no on-screen text overlays
```

The video is generated clean, and captions are added afterward with `quickdesign video subtitle`, which runs speech recognition on the actual audio.